`claude-opus-5-5` is the model ID written in the body of Claude's beta token counting request on Google Cloud (Google managed), the operation that counts a Message's tokens without creating it. The ID appears with no prefix:

```json
"model": "claude-opus-5-5"
```

The Amazon Bedrock token counting request names the same model with an `anthropic.` prefix instead:

```json
"model": "anthropic.claude-opus-5-5"
```